**A location pin doesn't carry over by itself**

An agent pinned to `"us"` becomes unpinned if its move to a new model doesn't repeat the pin, because Claude Managed Agents (beta) replaces the full `model` value in that update. Agents that list other agents sharing the pin behave differently: their update is answered with a 400 error. Both results are avoided the same way, by sending `inference_geo` alongside the new model's ID.